`claude_code_token_usage_tokens_total` is the Prometheus series for Claude Code token usage. Summed `by (type)`, it splits into four types: input, output, cacheCreation and cacheRead. Kashyap Coimbatore Murali's Claude Code ROI guide shows this sample result:

```promql
sum(claude_code_token_usage_tokens_total) by (type)
{type="input"} 751
{type="output"} 1863
{type="cacheCreation"} 2136
{type="cacheRead"} 78465
```

Grouping the same sum `by (user_email)` instead gives token usage for each user.